A developer runs a recipe chatbot on `claude-haiku-4-5` because it is fast and cheap, but week-long meal plans come out poorly organized. She wants a stronger model to help with planning while Haiku keeps writing.

The Claude API's advisor tool (beta `advisor-tool-2026-03-01`) fits. The request's top-level `model` is the executor, which generates most tokens, and the `model` inside the tool definition is the advisor, which gives strategic guidance mid-generation.

```json
{"type": "advisor_20260301", "name": "advisor", "model": "claude-opus-4-8"}
```

Executors `claude-haiku-4-5` and `claude-sonnet-4-6` share one list of valid advisors: `claude-mythos-5-2`, `claude-fable-5-2`, `claude-mythos-5-1`, `claude-fable-5-1`, `claude-mythos-5`, `claude-fable-5`, `claude-opus-5-6`, `claude-sonnet-5-6`, `claude-opus-5-5`, `claude-opus-5`, `claude-opus-4-8`, `claude-opus-4-7`, `claude-opus-4-6`, `claude-sonnet-5-5`, `claude-sonnet-5`, `claude-haiku-5-5`, or `claude-sonnet-4-6`. An invalid pairing returns `400 invalid_request_error`. Note that `claude-haiku-4-5` is not on the list, so it cannot advise itself.